Months into building a garden-planning chatbot, its developer has thought only in sentences: a question goes to Claude and advice about tomatoes comes back. Then a teammate asks exactly how much input and output each conversation involves, and character counts turn out to be the wrong unit.

Claude does not process characters directly. Text provided to Claude, which is a series of characters, is first encoded into a series of tokens, and the model processes those. Tokens are a language model's smallest individual units and can be words, subwords, characters, or bytes in the case of Unicode. They usually stay hidden for anyone working at the text level, which is why the developer never met them. They become relevant once a model's exact inputs and outputs are being examined.

For exact counts, the developer uses token counting with the model the chatbot uses.